An `allowedMcpServers` list in Claude Code that contains only one entry type shuts out the other transport. With only `serverUrl` entries, a stdio MCP server is blocked whatever its command, because no name or command entry exists to match.

```json
{ "allowedMcpServers": [{ "serverUrl": "https://mcp.example.com/*" }] }
```

With only `serverCommand` entries, an HTTP server such as one named `my-api` is blocked, because there are no name entries to match. Servers that skip the allowlist check are unaffected in both cases.